**The day counts in an EFS bucket, from shortest to longest**

One way to learn the storage rules of an Enterprise Frontier Safeguards (EFS) customer-held Amazon S3 bucket is to sort them by interval. All of them come from the Terraform setup, whose eleven lifecycle rules must stay as written: dropping a required rule or adding an expiry rule makes the bucket fail "Test setup" or a later check.

- **Daily.** S3 Inventory lists the bucket's own contents in Parquet, all object versions included. `anthropic-slab` and `anthropic-media` deliver to the prefix `inventory`, while `anthropic-safeguards-slab` and `anthropic-safeguards-media` deliver to `safeguards-data/inventory`.
- **3 days.** Noncurrent versions expire under `slab/`, `media/`, `safeguards-data/slab/`, `safeguards-data/media/`, both inventory folders, `transcripts/` and `review-summaries/`.
- **7 days.** `anthropic-abort-incomplete-multipart` aborts an unfinished upload this long after initiation, anywhere in the bucket.
- **14 days.** Reports under `inventory/` and `safeguards-data/inventory/` expire.
- **`transcripts_expiry_days` (default 28).** `anthropic-efs-transcripts-expiry` and `anthropic-efs-review-summaries-expiry` use it for `transcripts/` and `review-summaries/`.
- **`review_expiry_days` (default 2555).** `anthropic-efs-review-expiry` applies it to every object whose name starts with `review-`, and again to noncurrent versions.
- **No expiry.** Current objects in the four retained-data folders under `slab/` and `media/` names are never aged out by these rules.

The other bucket-wide rule, `anthropic-expire-delete-markers`, has no day count; it sets `expired_object_delete_marker = true`.

Summaries fall under two rules, because `review-summaries/` begins with `review-`. With both defaults, a summary expires at 28 days while a case under `review-cases/` lasts 2555. If `review_expiry_days` were lower than `transcripts_expiry_days`, the summary would follow that lower number.